**Worked example: finding the right Claude API path for an organization-wide activity report**

Suppose a developer is asked to report how much activity an entire organization had over a span of dates, using the Claude API. The operation that matches this request is "Get Activity Summaries," a beta endpoint. The match can be checked by comparing the request with the endpoint piece by piece.

1. The report must cover everyone in the organization. Get Activity Summaries returns organization-wide figures, and its path starts with `/v1/organizations`.
2. The report is about activity. The next path segment is `analytics`, and the last is `summaries`, which names what comes back: activity summaries.
3. The report covers a span of dates. The endpoint produces its summaries for a date range.
4. The developer wants to read data, and the endpoint uses the HTTP method `GET`.

Putting the method and the segments together gives the full request line:

```
GET /v1/organizations/analytics/summaries
```

Before building on it, the developer notes that this endpoint is in beta. Its reference page on platform.claude.com is titled "Summaries" and sits in the beta area of the Claude API documentation, among the organization analytics pages.